**Worked example: a CAR T cell grant figure with Claude and BioRender**

A researcher who uses Claude as an individual needs a two-panel figure for a grant proposal and has an active BioRender account.

*Connecting.* She opens BioRender in Claude's connectors directory, connects it to Claude, and follows the instructions to authenticate with her BioRender account.

*Describing the figure.* For proposal figures, the BioRender connector works from a description of the research or experimental design, so she writes:

```
I'm working on a figure for a grant proposal about chimeric CAR T cell
therapy targeting solid tumors. I need two panels: 1. T cells engineered
with chimeric antigen receptors 2. CAR T cells mediate cancer cell death.
Can you help me find templates that show CAR T cells receptors and CAR T
cells trafficking and targeting cancer cells?
```

A request of this kind gets relevant template and icon suggestions, which she can use to build a figure that is clear to reviewers.

*Going further.* Template search is one of three things the connector does. She can also ask Claude to find her own BioRender files or those shared with her, and she can ask for a new figure to be drafted from her description, from a sketch, or from a template.

*Accounting for usage.* Her searches are free whichever BioRender plan she is on. Should she have a figure drafted, that counts toward her BioRender AI usage.